**Claude created a file with the code execution tool in one API request, and in my next request it was gone. I assumed the sandbox carried over between calls. Doesn't it?**

By default it doesn't. Every Claude Messages API request that uses the code execution tool gets a new container, the sandbox where Claude's Bash commands and file operations run. Your second request therefore ran somewhere different from the first.

The way to continue in the same environment is container reuse. A code execution response includes a top-level `container` object with an `id`. Save that ID and pass it back in a later request, and the request runs in that earlier container instead of a new one.